Customer-managed keys must be turned on for an organization before it can use its own encryption key with Enterprise Frontier Safeguards (EFS, beta) on Claude Models on Google Cloud (Anthropic managed). Attaching such a key to a workspace has a second effect: Access Transparency, which records Anthropic personnel access to the data it covers, turns on for that workspace. You can't turn Access Transparency off after that.